# MCP SDK working group

The SDK working group of the Model Context Protocol (MCP) keeps the official SDKs consistent, conformant, and current with the specification. Felix Weinberger (GitHub `felixweinberger`) leads it as its only lead. On Discord the group uses the channel `#general-sdk-dev`. It is one of the active MCP working groups, each of which runs under a charter.